**Q: I've used `claude mcp add` with scopes and headers for ages. Can I pass those along with `--web`?**

You can't. In Claude Code, `claude mcp add --web` accepts a name and an https address and nothing more, with the name first:

```bash
claude mcp add --web <name> <url>
```

For example:

```bash
claude mcp add --web notion https://mcp.notion.com/mcp
```

Extra options stop the command with `--web takes only a name and an https address`. Either remove the options that the message names, or drop `--web` and use `--transport http`. The second choice is the one for setting a scope, headers, or OAuth options, and it adds the MCP server to your Claude Code configuration, whereas `--web` creates a connector on your claude.ai account.